**Q: My new test class in anthropic-sdk-csharp should extend `TestBase` like the others I see, right?**

No, not if you are writing it by hand. In the anthropic-sdk-csharp repository (Anthropic's official C# SDK), `TestBase` is the base class for the generated tests. Hand-written tests are plain xunit classes laid out as arrange / act / assert, and they don't inherit from it. Two other conventions from the repository's CLAUDE.md guide apply when you write the class. `Xunit` is a global using, so the file needs no `using Xunit;` line of its own. Async SDK calls made inside a test take `TestContext.Current.CancellationToken` as their cancellation token.